**Our memory paths include accented letters that users type. Are there Unicode or length rules in Claude API memory stores?**

There are both. In the beta memory stores API, a memory path must be in Unicode Normalization Form C, so convert user-typed names to that form before you send them in `path`. The path can be at most 1,024 bytes long.

Some characters are barred outright: control characters, format characters, and the line and paragraph separators U+2028 and U+2029. If your paths are built from text that people paste in, screen for those characters first. The rules apply to the new `path` that you pass when renaming a memory through the Update a Memory endpoint.